**Q: New to this. What does it actually involve to have Claude use our own encryption key from Azure?**

The feature you want is customer-managed encryption keys (CMEK), and Azure Key Vault can hold the key. Setup has three parts. First, you create a key in your own Azure Key Vault. Second, you give Anthropic access to that key by assigning a role to Anthropic's application. Third, you put the key to use in Claude Platform or Claude Enterprise.

The first two parts happen in Azure, through the portal or the Azure CLI. Whoever then adds the key in Claude needs the vault URI, the key name, and the tenant ID. Claude Code can also set the feature up for you with this prompt:

```text
/claude-api help me configure a customer-managed encryption key with Azure Key Vault
```